Every time Tomasz opens a chat to work on his recipe-planning app, he retypes the same background about his users and his limits. He is also unsure which parts of the work he should hand to AI at all.

The first lesson of Claude Academy's "AI Fluency for builders" course addresses both problems. The course is for product people, designers and makers, and its opening lesson, "Welcome to AI Fluency for builders", sets three goals. By the end, a learner can define AI Fluency and explain how it applies to their role as a builder. They can build a reusable brief that gives AI their values, constraints and context, which replaces the retyping. They can also decide if, when and where to delegate to AI in the builder process. Tomasz can work through the 15-minute lesson and keep the brief for future sessions.